No hand-written paging loop is needed to poll the events of a Claude Managed Agents session from Ruby. Every event carries a type, which is a Symbol such as `:"agent.message"`, and an ID, so a poll can pick out the events it cares about. The beta method that lists them is `client.beta.sessions.events.list`, and `auto_paging_each` moves through the pages.

```ruby
client.beta.sessions.events.list(session.id).auto_paging_each do |event|
  puts event.id if event.type == :"agent.message"
end
```